The `cutout` option of `drawParticipant` in the Zoom Layers API sets the shape of a participant's video and accepts six values. `"person"` performs AI background removal (v5.9.3+). `"rectangle"` is a rounded rectangle (v5.11.0+). Four more need v5.11.3+: `"standard"` for full uncropped video, `"circle"`, `"square"` and `"verticalRectangle"`. The Zoom plugin's immersive-mode guide states that every shape has 30px rounded corners except `"standard"`, whose corners are squared.

```javascript
cutout: 'person'  // Optional: "person"|"standard"|"rectangle"|"circle"|"square"|"verticalRectangle"
```